**File types and folders outside sensitivity label blocking**

Sensitivity label blocking (beta, Claude Enterprise plans) has the Microsoft 365 connector check Word, Excel, and PowerPoint files, PDFs, and MP4 videos for blocked Microsoft Purview labels. Other file types go unchecked, for example text files, images, archives, and email messages saved as files. When Claude moves, copies, or deletes a folder, the files inside it aren't checked. Attachments such as images, text files, attached emails, and cloud links have no check of their own and are covered only by the label on the email.